**I'm new to Claude Tag. What actually happens once I add a credential to a Bundle?**

Sessions that use the Bundle can then reach the credential's hosts and paths with any HTTP method, and Claude Tag adds the credential to those requests. You add it with the Create Bundle Credential endpoint in Anthropic's beta organization API:

```
POST /v1/organizations/claude_tag/bundles/{bundle_id}/credentials
```

Note the limit that depends on the environment. In an Anthropic-hosted environment, this behavior does not apply to Claude's fetch tool, and it does not apply to API requests and Git operations on GitHub.